**Is the agent stuck or still working?**

Users of Daniel's budgeting tool stare at a blank panel during long tasks and reload the page, thinking it froze. Daniel wants a sign of life to show them, and he also hopes to print the agent's reasoning as it goes.

Claude Managed Agents (beta) offers the first through the `agent.thinking` session event, which indicates that the agent is making forward progress via extended thinking. It suits a "working on it" indicator.

The second wish is not met by this event. `agent.thinking` is a progress signal and carries no content. Its only fields are `type`, `id` and `processed_at`, the timestamp of when the thinking was produced, so there is no reasoning text to extract. Daniel can update his indicator when he sees `agent.thinking` and take the words for the user from `agent.message` events, which hold the agent's response.